**Q: For our "exit" button I planned to call endMeeting() for everyone, attendees included. That's just how you get out of a Zoom call in the SDK, isn't it?**

No, the Zoom Meeting SDK has two separate calls. As the Zoom plugin's Embed Meetings guide in Anthropic's knowledge-work-plugins repository shows, a participant leaves with `client.leaveMeeting()`. The other call, `client.endMeeting()`, ends the meeting and is for the host only, so an attendee's exit button should use `leaveMeeting()`.

```javascript
// Leave meeting (participant)
client.leaveMeeting();

// End meeting (host only)
client.endMeeting();
```

Client View, the full-page mode with the traditional Zoom UI, handles departure through a URL. On leaving, the user is redirected to the `leaveUrl` specified in `init()`, which the guide's example sets to `'https://your-app.com/meeting-ended'`.